Claude Managed Agents (beta) rests on four core concepts: agent, environment, session and events. The agent defines the model and its tools, the environment configures where work runs, the session is a running agent instance, and events are the messages exchanged with the application. The workflow has five steps: create an agent, create an environment, start a session, send events and stream responses, then steer or interrupt the agent as needed.